**A conversation with the network security lead before EFS setup**

Priya runs a platform that serves Claude to business customers through Claude Models on Google Cloud (Google managed). She is adopting Enterprise Frontier Safeguards (EFS), a beta feature that keeps retained prompts and responses in a Cloud Storage bucket in her own project. Marcus manages her company's Google Cloud controls.

**Marcus:** We have a VPC Service Controls perimeter, and domain-restricted sharing is on. Does that matter?

**Priya:** Yes. Either control can block EFS setup, so we talk to our Anthropic account team before we start. Our Google Cloud account team can help as well.

**Marcus:** What would I have to change in the perimeter?

**Priya:** It has to allow the EFS service accounts.

**Marcus:** Where do I get their names?

**Priya:** There are three places. The EFS Terraform module lists them in `cms-setup/accounts.tf`. They also show up in the commands that link a Google Cloud project and in the commands that give access to our encryption key.

**Marcus:** Once the project is working, could our internal tools call Claude through it? It would save me configuring another one.

**Priya:** No. Every end customer has a user profile, and we send its ID with each request we make for them. On the models that EFS covers, the project turns away any request that doesn't have an active profile. Our own traffic needs another project.

**Marcus:** And customers who don't have EFS?

**Priya:** They get the same answer. The EFS project is reserved for end customers with EFS, and everyone else is served from other projects.